The AWS API MCP Server provides two tools, according to its page in the Claude marketplace on claude.com. The first tool listed is `suggest_aws_commands`, and the second is `call_aws`. These make up the whole tool list on the page for the server, whose stated purpose is to let AI assistants manage AWS resources using AWS CLI commands.